A restored database in self-hosted Claude Managed Agents doesn't carry the agent pauses that were applied after its backup. The restore lifts them, and pauses from risk detection are no exception. Only an operator who is sure of two things can skip the extra procedure: that no agent was paused since the backup, and that no sandbox was force-stopped since then. Everyone else follows "Keep a pause through a database restore", which leads back to the restore steps.